**Q: `allow_mcp_servers`: what does it expose to sandbox code, and what's the default?**

It exposes no host. Claude Managed Agents (beta) connects to MCP servers from Anthropic's servers, so this networking setting of a `limited` cloud environment opens nothing to code in the sandbox. It is off by default, and leaving it off is recommended.

With it off, list the host of each MCP server you operate or trust in `allowed_hosts`, because a check at session creation rejects a request whose MCP server host is missing. Unlike the setting itself, a listed host is open to sandbox code.

The name varies by SDK: `allowMcpServers` in Java, `allowMCPServers` in PHP, `AllowMcpServers` in C#, and `AllowMCPServers` in Go.